`/sales:forecast` is a Claude command that produces a sales forecast in three cases: best, likely, and worst.

```
/sales:forecast
```

Each at-risk deal comes with one action. According to Anthropic's Claude for sales page, the output is in the format leadership expects and is ready for the forecast call.